A game designer wants characters who notice when a player sounds annoyed and answer in a fitting tone, each with a different accent. Anthropic's case study on Hume AI describes EVI, Hume's flagship voice-to-voice AI platform, which does this kind of work. According to the case study, EVI can detect nuances in a user's tone of voice, generate responses with appropriate emotional resonance, and support a wide range of personalities, accents, and speaking styles. Hume integrated Claude with EVI. Founder Alan Cowen said Claude's natural language capabilities and emotional intelligence "complement EVI's voice processing abilities perfectly, enabling fluid, context-aware conversations that feel remarkably human."